**Log retention window for Claude on Microsoft Foundry: does Anthropic suggest a number?**

Yes: 30 days as a minimum, on a rolling basis. For Claude in Microsoft Foundry, Anthropic recommends logging your activity so that at least the most recent 30 days are always available. Two purposes are given. One is understanding how your usage behaves over time, and the other is being able to investigate a potential issue when it surfaces. "At least" makes 30 days a floor, so a longer window also meets the recommendation. The logging itself is done with Azure's services in your subscription; Azure Log Analytics, for example, lets you query and analyze request/response logs.